The newer tokenizer used by Claude 4.7 and later models and by Claude Mythos Preview turns the same input text into approximately 30 percent more tokens than earlier Claude models do. The exact increase depends on the content and the shape of the workload. For that reason, prompts should be recounted with the Claude API token counting endpoint, `messages/count_tokens`, against the model that will be used, without reusing counts measured on earlier models.